**Q: I need the access token from Claude Desktop on 3P to name our gateway as its audience. Can I set that directly, and does it apply to every identity provider?**

You can, with the `resource` string in the `inferenceIdpOidc` object of Claude Desktop on third-party (3P), available since version 2.7032.0. It sets the access-token audience of your gateway or proxy, as an https URL or an AD FS relying-party identifier.

Two conditions apply: `bearerTokenType` must be `access_token`, and your identity provider must support RFC 8707. For Entra ID, leave `resource` unset, since the scopes decide the audience there. Plan any change to this value, because users must sign in again after you change it.